Seeing the old and new version of a workflow before an edit is saved lets a GoHighLevel user review the change first. The Workflow Builder for GoHighLevel plugin in the Claude marketplace works this way when an existing workflow is modified, whether the edit rewrites a message, adjusts a wait or condition, shifts sending hours, or adds or removes a step. The skill responsible is change-automation.